**Q: tau2-bench install won't resolve `livekit-agents` for win32. What now?**

Drop the `voice` extra. The τ-bench setup guide in Anthropic's "Picking the Right Model" workshop lists this among its known install gotchas, which arise especially on `uv`: `livekit-agents>=1.5.0` has no win32 resolution. Because `uv` locks all optional extras at once, one unresolvable dependency in an extra breaks `uv sync` even if you never meant to install that extra.

Delete the `voice` block from tau2-bench's `pyproject.toml` and remove it from the `all = [...]` meta-extra. The workshop's airline smoke test does not need `voice`. Afterwards, delete the stale `uv.lock`, run `uv sync` again, and keep the change out of your commits.